An online bookshop's catalog tools live at `mcp.example.com`. A developer listed `example.com` as permitted, assuming that everything beneath it would be included, yet the agent still can't be saved.

Self-hosted Claude Managed Agents matches exact hostnames. The allowlist for Model Context Protocol (MCP) servers, the services that give agents tools for other systems, is the `mcp.allowed_hostnames` list in the YAML settings file. An entry doesn't cover its subdomains, so `example.com` does nothing for `mcp.example.com`. The full name has to appear:

```yaml
mcp:
  allowed_hostnames:
    - mcp.example.com
```

The bookshop's file already has an `mcp` section, so the developer edits that section instead of adding a second one. After applying the change, he adds the catalog server's URL to the agent with the MCP connector.